**I'm new to Claude Cowork and we keep everything in monday.com. What would the monday.com plugin actually let me do?**

According to its marketplace listing, the monday.com plugin brings your monday.com work into every Claude Cowork conversation, and it names four things you can do from there. You can manage tasks, surface the status of a project, collaborate on docs with live data, and build forms. The listing says these activities apply across work management, CRM, dev and service, and that all of them happen through natural language. In practice, that means you describe what you want inside the Cowork conversation, for example a task to add or a project whose status you want to see.